**The Tech Innovation theme: an overview**

Anthropic's `anthropics/skills` GitHub repository holds skills for Claude. A skill is a folder of instructions, scripts and resources that Claude loads dynamically to improve its performance on a specialized task. One of these folders is `theme-factory`, and among its files is a theme definition called Tech Innovation, stored at `skills/theme-factory/themes/tech-innovation.md`.

The file opens by describing Tech Innovation as "a bold and modern theme with high-contrast colors perfect for cutting-edge technology presentations." The rest of the definition covers three things: a color palette, a pair of typefaces, and a list of suitable uses.

Four colors make up the palette, each given as a hexadecimal color code. They are Electric Blue (`#0066ff`), Neon Cyan (`#00ffff`), Dark Gray (`#1e1e1e`) and White (`#ffffff`). Two of the four are colored accents and two are neutrals, one very dark and one pure white.

For type, the theme stays within a single font family. Headers are set in DejaVu Sans Bold, and body text is set in DejaVu Sans, so headings and paragraphs differ by weight.

Under the heading "Best Used For," the theme file names five kinds of material: tech startups, software launches, innovation showcases, AI/ML presentations, and digital transformation content. All five concern technology, which matches the theme's opening description.